An Admin API key (`sk-ant-admin...`) covers most Claude Admin API endpoints, yet it cannot manage service accounts. That resource is OAuth-only, meaning the request must carry an `org:admin` bearer token. Once the client is authenticated that way, Python code can call `create`, `list` or `archive`:

```python
for account in client.beta.organization.service_accounts.list():
    print(account)
```

The REST location is `/v1/organizations/service_accounts`, and the CLI form is `ant beta:organization:service-accounts create|list|archive`.